In the config file of an amateur-astronomy observing planner, Claude models are grouped by family. The maintainer wants to mark which entries can plan a night's targets at `high` effort and then answer quick follow-ups at `low` without disturbing the cached start of the conversation.

Per-message effort does this on the Claude API, in beta through the Messages API, using an empty `system` message with `output_config.effort` and the `mid-conversation-output-config-2026-07-01` header. Ten models qualify:

- **Fable (two):** Claude Fable 5.2 and Claude Fable 5.1
- **Mythos (two):** Claude Mythos 5.2 and Claude Mythos 5.1
- **Opus (three):** Claude Opus 5.6, Claude Opus 5.5 and Claude Opus 5
- **Sonnet (two):** Claude Sonnet 5.6 and Claude Sonnet 5.5
- **Haiku (one):** Claude Haiku 5.5

The flag belongs on individual versions, since a family-wide flag would be wrong: Claude Fable 5 lacks support and returns a 400 error. Other platforms may list fewer models.